**Walk me through the Azure permissions for cma-server's Key Vault access?**

Start with a key vault that belongs only to this self-hosted Claude Managed Agents deployment and that uses Azure role-based access control. The dedicated vault matters because an Azure role applies to the entire key vault; it can't be narrowed to the `prefix` in your `secret_store` settings. Then:

1. Open `azure-key-vault-role.json` in the release archive's `iam/` directory and replace `SUBSCRIPTION_ID`.
2. Create a custom role from that file.
3. Assign the role, on the key vault, to the identity that the server runs as.

Afterward, run `cma-server validate-store` against the key vault before you rely on it.